`ant apply` (`ant` CLI 1.30.0 or later), when run in an interactive terminal, prints a plan and waits for approval. The plan lists the credentials, host, organization, and workspace for the Claude API resources, along with the action planned for each file, such as `create`. It ends with this prompt:

```text
Apply these changes? (y)es / (n)o / (d)etails
```

Answering `d` shows the fields of each new resource, or a field-by-field diff of each update.